The runtime stage of the Zoom plugin's multi-stage Docker pattern for a Meeting SDK Linux bot (anthropics/knowledge-work-plugins) starts again from `ubuntu:22.04` and takes two things from the earlier builder stage. The compiled bot binary, `meetingBot`, goes to `/usr/local/bin/`, and the SDK's shared libraries, matched by `lib*.so`, go to `/usr/local/lib/`.

```dockerfile
# Runtime stage
FROM ubuntu:22.04
COPY --from=builder /app/build/meetingBot /usr/local/bin/
COPY --from=builder /tmp/lib*.so /usr/local/lib/
```